Does this piece of information have to be loaded every time, or only under certain conditions? Authors of Claude skills (custom instructions kept in a SKILL.md file) are advised to ask that question about each item they include. Its purpose is to keep unnecessary content from bloating the context window, which holds what Claude has loaded for the conversation. The advice appears under the heading "Appropriate file sizes" in Anthropic's November 19, 2025 guide "How to create Skills."